Paper sign-in sheets and a shared spreadsheet are how a training coordinator at a construction firm currently tracks who has attended a Claude Enterprise workshop. She can't say which sites are covered, and leadership wants people trained before further features are switched on for them.

Her company already runs an LMS, a learning management system, and the Claude Enterprise administrator guide recommends using it. An organization that has an LMS can package its Claude training into trackable courses. Tracking lets her monitor enablement coverage, meaning how much of the workforce has completed the training. She can also tie course completion to access or to feature rollout milestones, for instance by treating completion of a course as the step that comes before a team's next rollout stage. This recommendation applies only to organizations that use an LMS.